**Glossary for authors of Python browser drivers**

These terms belong to the browser toolset, in beta in Anthropic's Python SDK, which connects Claude's browser use tool to a browser that you operate.

**Base class.** `BetaAbstractBrowserToolset20260801`, which you extend to write a driver. The TypeScript SDK has a class of the same name. In Python it lives in `anthropic.tools.browser`, next to `BetaBrowserState`, `BetaScreenshotResult`, `BetaBrowserNavigateResult`, `BetaToolsetCallContext` and `BetaURLContext`.

**Backend.** Your wrapper around an automation library such as Playwright. A driver like `MyBrowser` receives it along with the toolset options and translates member calls into backend calls.

**Member.** One browser action, such as `screenshot` or `left_click`. Member input types come from `anthropic.types.beta`.

```python
def screenshot(
    self, context: BetaToolsetCallContext, input: BetaBrowserScreenshotInput
) -> BetaScreenshotResult:
    data = self.backend.png_base64(input.tab_id)
    return BetaScreenshotResult(data=data, media_type="image/png")

def left_click(
    self, context: BetaToolsetCallContext, input: BetaBrowserLeftClickInput
) -> None:
    self.backend.click(input.target, input.tab_id)
```

The first hands back base64 PNG data for the requested tab. The second has no return value, and Claude reads "Clicked."

**State report.** The list of all open tabs plus whatever changed since the last report. No driver can omit it. Python supplies it through the `_browser_state` method.

**Tab entry.** One item of the report's `tabs` list, with four fields: `tab_id`, `title`, `url` and `active`. Its type, `BetaBrowserStateTabEntryParam`, is imported from `anthropic.types.beta`.

```python
def _browser_state(self, context: BetaToolsetCallContext) -> BetaBrowserState:
    return BetaBrowserState(
        tabs=[
            BetaBrowserStateTabEntryParam(
                tab_id=tab.id,
                title=tab.title,
                url=tab.url,
                active=tab.id == self.backend.active,
            )
            for tab in self.backend.tabs()
        ],
        state_changes=self.backend.drain_changes(),
    )
```

**`ToolError`.** The exception that a URL policy raises to refuse a URL, imported from `anthropic.tools`.